**Do tool inputs arrive already checked?**

Assume that they don't. In the computer toolset of Claude's Python and TypeScript SDKs (beta), checking the fields of a call is left to the driver that you write to operate the desktop. Values for `duration`, `repeat` and `scroll_amount` aren't limited by the SDK. When a call can't be run, refuse it with a clear message, since Claude reads that text and can try again with fixed input. The refusal is a `ToolError`, raised in Python and thrown in TypeScript. The cap here is illustrative.

```python
from anthropic.tools import ToolError

def check_scroll(scroll_amount: int) -> None:
    if scroll_amount > 50:
        raise ToolError(f"scroll_amount {scroll_amount} exceeds this driver's cap of 50")
```